**Q: Which setting actually makes a deny stick in Claude's Inference hooks: the Enforce switch or the Mode dropdown?**

Mostly the switch. In Claude Enterprise Inference hooks, leaving **Enforce verdicts** off means your AI security server, the service that returns allow or deny, is never contacted and nothing gets inspected. Once **Enforce verdicts** is on, a deny blocks the request under either **Allow the request** or **Block the request**.

Those two **Mode** options answer a different question: what happens when the server is unreachable or its verdicts time out. **Block the request** stops inference in that case, and **Allow the request** lets the request reach the model without inspection. The dropdown's third option, **Shadow mode**, is the exception, because under it a deny blocks nothing.